June 2026 is the month up to which Claude Mythos 5.1 knows the most and can be relied on the most. Anthropic calls that point the reliable knowledge cutoff. A developer checking how recent the training data of `claude-mythos-5-1` is will find a matching answer, because the value listed as its training data cutoff is June 2026 too.